# Worked example: reading payloads from the Claude API's beta webhooks

Every payload is a `BetaWebhookEvent` whose `data` holds one member of the `BetaWebhookEventData` union, and that member's `type` string determines which fields follow. The union spans session, vault, vault credential, agent, deployment, deployment run, environment, memory store, user profile, external key and External Storage events. Values below are placeholders.

**Payload A**

```json
{
  "type": "event",
  "id": "<event ID>",
  "created_at": "<RFC 3339 timestamp>",
  "data": {
    "type": "user_profile.enforcement_action_opened",
    "enforcement_action_id": "enac_...",
    "organization_id": "<organization ID>",
    "user_profile_id": "<user profile ID>",
    "id": "<user profile ID>"
  }
}
```

An enforcement action was opened on the user profile named in `user_profile_id`, and `enforcement_action_id` (form `enac_...`) identifies the action. The matching type for a resolved action, `user_profile.enforcement_action_resolved`, has the same four fields. A third user profile type, `user_profile.program_status_updated`, is shorter: it has no enforcement action field, only `user_profile_id` (the profile that triggered the event), `organization_id` and `id`.

**Payload B (the `data` object only)**

```json
{
  "type": "session.thread_terminated",
  "organization_id": "<organization ID>",
  "session_id": "<session ID>",
  "session_thread_id": "<session thread ID>",
  "workspace_id": "<workspace ID>",
  "id": "<session ID>"
}
```

This member is `BetaWebhookSessionThreadTerminatedEventData`. To find the thread that the event is about, read `session_thread_id`, and read `session_id` for the session that triggered it. Unlike payload A, it includes a `workspace_id`.

In both payloads, the `id` inside `data` is the ID of the resource named by the prefix of `type`. It is deprecated, so code should use `user_profile_id` for A and `session_id` for B.